How fast can a comparison script send Chat Completions calls once its OpenAI client has `base_url="https://api.anthropic.com/v1/"`? The script is using the Claude API's OpenAI SDK compatibility layer, and the answer lies in the limits of a native endpoint. Anthropic rate limits this traffic under its standard limits for `/v1/messages`, so those are the figures to check. The `retry-after` header is fully supported in the layer, while the request limit itself arrives in `x-ratelimit-requests` and the token limit in `x-ratelimit-tokens`.